A QA lead would rather build his own short list of benchmark tasks than reuse the 20 that came with a workshop. He wants it to cover easy, middling and hard cases in the same way.

The eval-audit-and-sweep skill, from the Picking the Right Model workshop in anthropics/cwc-workshops, gives a procedure for regenerating its difficulty-stratified tau2-bench task list when a user wants that. It has three steps. First, run Haiku with thinking off on all 50 airline tasks a few times; the Haiku model in the skill's sweep is `claude-haiku-4-5`. Second, bucket the tasks by pass count, so tasks that passed the same number of times sit together. Third, sample across the buckets. The pass count serves as the measure of difficulty, so drawing from each bucket spreads the list over difficulty levels. The resulting IDs go to tau2 through `--task-ids`.